Two very different lifetimes apply in an Amazon S3 Case bucket for Enterprise Frontier Safeguards (beta). Message Transcripts under `transcripts/flagged/` expire after up to 30 days, and any you need beyond that must be copied elsewhere. Safety Cases (requests to investigate), Safety Notices from Anthropic and your response files default to 2,555 days, roughly 7 years. For longer retention of those three kinds, deploy the setup file with `review_expiry_days` (Terraform) or `ReviewExpiryDays` (CloudFormation). The same day count caps how long such a file stays as a noncurrent version once expired, replaced or deleted.